**Weird one: my Claude Managed Agents session is still running happily, but nothing it saves shows up in its memory store anymore. The only thing I changed was archiving that store this morning. Related?**

Yes, the archive is the cause. Archiving a memory store in Claude Managed Agents blocks writes to it. A session that was already running keeps going, which is why yours looks healthy, but its writes no longer reach the archived store. New sessions can't reference that store at all.

The block is permanent, because Managed Agents has no unarchive operation. For that reason a production memory store shouldn't be archived as cleanup, only when someone explicitly asks for it.